Claude's Excel Skill, with the skill ID `xlsx`, generates multi-sheet Excel workbooks that automatically include formulas, formatting and charts. The Claude Cookbook notebook "Claude Skills for financial applications" (October 15, 2025), which runs `claude-sonnet-5-5` through the beta Messages API, applies it to financial dashboards. It lists Profit & Loss statements, balance sheet analysis, cash flow tracking and KPI (key performance indicator) visualizations as dashboard content, and describes this as work that would typically require hours by hand.